Logging the HTTP status of each Claude reply next to its content needs access to the underlying response. In the Anthropic Go SDK, you declare an `*http.Response` variable before the call, attach its address as a trailing request option, and deal with any returned error first. After that, the variable's `StatusCode` and `Header` fields are readable. The option that fills the variable is `option.WithResponseInto`.

```go
params := anthropic.MessageNewParams{
	MaxTokens: 1024,
	Messages: []anthropic.MessageParam{
		anthropic.NewUserMessage(anthropic.NewTextBlock("Name three prime numbers.")),
	},
	Model: anthropic.ModelClaudeOpus5_6,
}

var response *http.Response
message, err := client.Messages.New(context.TODO(), params, option.WithResponseInto(&response))
if err != nil {
	panic(err.Error())
}
fmt.Println(response.StatusCode, response.Header, message.Content)
```